**Q: Are the Claude API's monthly cost cap and its per-minute throttles two unrelated systems? I've been documenting them on separate wiki pages.**

They're distinct limits, but one concept ties them together: the usage tier. The Claude API organizes an organization's limits into tiers, and every tier carries both kinds. One is the spend limit, the maximum monthly cost for API usage. The other is the set of rate limits, the maximum requests per minute (RPM) and tokens per minute (TPM). Your organization is placed on a tier automatically and can reach a higher one over time. A single wiki page titled after the usage tier, with the spend limit and the rate limits as two subsections, would mirror how the platform arranges them.